A biotech lab's software group runs some pipelines on Claude Fable 5 and newer ones on Claude Fable 5.1. They want one short policy for how hard each model should work on jobs ranging from renaming sample files to rewriting an analysis engine.

Most of the policy can be shared. The effort parameter (`output_config.effort`), which trades capability against tokens, defaults to `high` on both models, and both should start there. Routine jobs move down to `medium` or `low`. For Claude Fable 5.1 that step also suits latency-sensitive work, and it should come only after evals show quality holds.

The top end differs. The most capability-sensitive workloads on Claude Fable 5 use `xhigh`. Claude Fable 5.1 supports all five levels, and its most capability-sensitive agentic and coding work, such as the engine rewrite, can go to `xhigh` or `max`.